A podcast producer's recording bot loses its feed partway through a Zoom interview. Reading the logs, his developer notices that the code opened a connection twice for the same stream, and the first one died at that moment.

Zoom RTMS, the WebSocket protocol that carries live meeting media, allows only one connection per stream. The Zoom Plugin's RTMS connection reference, in Anthropic's knowledge-work-plugins repository, lists this as a critical gotcha: connecting a second time with the same stream ID kicks out the first connection. Its fix tracks live connections in a map keyed by stream ID and connects only when no entry exists:

```javascript
if (!activeConnections.has(streamId)) {
  connectToRTMS(serverUrl, streamId);
  activeConnections.set(streamId, ws);
}
```

With that check in place, a repeated call for the same `streamId` is skipped and the original connection stays up.